**Q: My framework parses the Zoom webhook body into JSON for me. I figured I could just stringify it again to check the signature, since the data is identical. That should be fine, shouldn't it?**

It isn't safe. The webhooks preflight runbook in the Zoom plugin (Anthropic's knowledge-work-plugins repository) says: "Do not re-serialize parsed JSON for signature material." The signature in the `x-zm-signature` header is computed over the raw request body. If the body you hash differs from the original bytes, for example after pretty-printing or re-stringifying, verification fails. Keep the raw body as it was received and use that when computing the expected signature. The runbook's decision tree names a raw body mismatch as one of two likely causes of a 401 invalid signature, with a secret mismatch as the other.